Declaring the 1M context window is the first step for each model that a provider serves with 1M tokens but that a Claude Desktop session on an LLM gateway assumes has 200K. The method depends on where the model list comes from. With models listed in `inferenceModels`, the administrator sets a larger context window for the model. With models that the app discovers from the gateway, the administrator marks the model as supporting 1M tokens in the gateway's model list and also sets `modelPrefer1mContext`.